`cache_read_input_tokens` in the `usage` object is normally zero on the first turn of a Claude Messages API conversation, because that turn writes the prompt cache instead of reading it. With cache diagnostics enabled, the same turn sends `previous_message_id: null`, so there is nothing to compare and `diagnostics` is always `null`. These values call for no troubleshooting.

```json
{
  "usage": {
    "cache_read_input_tokens": 0,
    "cache_creation_input_tokens": 41850
  },
  "diagnostics": null
}
```